Web page fetches in Code sessions can fail on a network that blocks api.anthropic.com, because the session contacts that host before fetching the page. For third-party (3P) deployments, Claude Desktop v1.37937.0 introduced a way on 2026-08-25 to drop that contact. It has to be turned on, since it shipped off by default, and the setting is `skipWebFetchPreflight`.